# Decision guide: does this setting go on the agent or the session?

Claude Managed Agents (beta, `managed-agents-2026-04-01`) splits configuration between two requests. CreateAgent always comes first and defines the agent. CreateSession then refers to that agent and an environment through its required `agent` and `environment_id` fields.

| You want to set | Request | Field |
| --- | --- | --- |
| The model or system prompt | CreateAgent | `model`, `system` |
| Tools and skills | CreateAgent | `tools`, `skills` |
| An MCP server's name and URL | CreateAgent | `mcp_servers` |
| MCP auth or environment variables from a vault | CreateSession | `vault_ids` |
| A repository to mount | CreateSession | `resources` |
| An opening message | CreateSession | `initial_events` |
| A spending cap | CreateSession | `budget` |

The five agent fields in the table sit at the top level of the agent object. A session changes them only through the `agent_with_overrides` form of its `agent` field, and those overrides are local to the session. CreateSession further accepts `title`, `metadata` and `async_tools`, the last written as `{"type": "enabled"}`.

GitHub access can take two forms. For access over MCP, declare the server on the agent with a type, a unique name and a URL:

```json
{ "type": "url", "name": "github", "url": "https://api.githubcopilot.com/mcp/" }
```

Its auth reaches the session as vault credentials, through IDs such as `vlt_abc123` in the optional `vault_ids` array.

To place a repository's files in the session, add a `resources` entry with `"type": "github_repository"`. That entry must include `url` and `authorization_token`. A `checkout` such as `{"type": "branch", "name": "main"}` picks the branch, and the files mount at `/workspace/<repo-name>` unless `mount_path` names another location.